An IT administrator at a research lab manages Claude Code on Linux workstations and WSL machines. Two requests are on her desk. The lab installs its sandbox helper programs in a custom location, and a team building on the SDK wants its own managed settings considered along with lab policy.

Claude Code 2.1.133 added a feature for each. For the first, the managed settings `sandbox.bwrapPath` and `sandbox.socatPath` specify custom locations for the bubblewrap and socat binaries. They apply on Linux and WSL, so she points each one at the lab's copy.

For the second, there is the admin-tier key `parentSettingsBehavior`, which accepts `'first-wins' | 'merge'`. It lets admins opt the SDK's `managedSettings`, known as the parent tier, into the policy merge. If she decides to include that tier, this key is where she opts in.